# Review notes: four new settings in a third-party Claude Desktop configuration

A colleague proposed these values for a third-party (3P) deployment. All four settings were added in Claude Desktop v20.24353.0 (2027-01-05). The table summarizes the proposal.

| Setting | Where | Proposed |
|---|---|---|
| `skillsEnabled` | remote `managedMcpServers` entry | on |
| `skillScanningAllowedFingerprints` | deployment settings | one fingerprint |
| `allowManagedHooksOnly` | Setup | `true` |
| `projectMessagingEnabled` | deployment settings | on |

**On `skillsEnabled`.** Do we trust this server? The field is off by default. Enabling it lets Claude Opus 4.8 and models released after it use the skills that the server offers. Those skills can run code, and the server can alter them whenever it likes, so approval depends on trust in the server.

**On `skillScanningAllowedFingerprints`.** This list allows skills and plugins that the security scan blocked. The user copied the fingerprint from the blocked item, which is the intended route. Please confirm that an administrator read the item's files before the fingerprint is added.

**On `allowManagedHooksOnly`.** The value `true` reaches further than the proposal may assume. It stops hooks from repositories, users, skills and all plugins, and our own plugins are included. Users also lose `/goal`. On devices that have Claude Code managed settings, sessions follow those instead, so check which devices that describes.

**On `projectMessagingEnabled`.** This one is incomplete. It is off by default, and turning it on has its effect only with `projectCoordinatorEnabled` on too. With both enabled, Claude can send messages between a user's own projects once that user allows it. Add the second setting or drop this line.